Testing a binder screen on a target other than PD-L1 calls for both expected positives and expected negatives. Positives are the natural partner taken from a deposited complex, any public engineered binder, and known binders in every available format, with antibodies converted to single chains by the back-tests' own method and marked as user-built constructs. Negatives are a shuffle, two or three unrelated folded proteins of similar size, and decoys, meaning same-format binders of other targets. This recipe comes from the back-tests page of Anthropic's Binder Gauntlet guide.